**Removing a Claude Tag channel with Terraform returns `slack_channel_enabled`. I never set `enabled` on this channel, so what is it complaining about?**

The code means Claude is on in that channel, and the Claude Tag API (beta, Claude Enterprise organizations only) refuses the removal for that reason. A channel with no stored `enabled` value inherits one, and Claude is on when no settings level sets it.

To confirm, read `settings.enabled` from the `anthropic_beta_claude_tag_slack_channel` data source with `include_inherited = true`, which returns the settings that apply after inheritance.

The fix is to apply `enabled = false` in the channel resource's `settings`, then remove the channel. An organization with a restricted compliance configuration is the exception, because there the API removes a channel even while Claude is on.